Someone who wants to review a website's robots.txt file, its sitemaps, its indexing, its canonicals, its site speed and its schema can find all six checks named in one claude.com marketplace entry. That entry belongs to the plugin called SEO & GEO & AEO Optimizer - Automations.app. The claim that the plugin examines these six items comes from its own marketplace listing.